An internal dashboard at a weather-app company is meant to show recent activity across the whole organization on Claude Platform on AWS. The developer grants the dashboard's role the right permission, calls the endpoint, and gets an error back.

The endpoint is `GET /v1/compliance/activities`, authorized by the IAM action `aws-external-anthropic:ListComplianceActivities`. It reads the Activity Feed, part of the Compliance API. The feed is the organization-wide audit log, and it includes access transparency events, which makes it the fitting data source for a single view of activity.

Permission alone is not enough, though. Until the Compliance API has been set up for the organization, the route returns an error even for a principal that holds the action. The developer's next step is to complete that setup, then retry the request.